**Q: Is preserved thinking an Opus-only feature? We also run Sonnet and Haiku and want to know which agents need append-only handling.**

It covers more than Opus. Preserved thinking, where Claude keeps its earlier thinking through a conversation, is stable on nine models:

- `claude-fable-5-2` and `claude-fable-5-1`
- `claude-mythos-5-2` and `claude-mythos-5-1`
- `claude-opus-5-6` and `claude-opus-5-5`
- `claude-sonnet-5-6` and `claude-sonnet-5-5`
- `claude-haiku-5-5`

An agent on Claude Sonnet 5.6, Claude Sonnet 5.5 or Claude Haiku 5.5 therefore follows the same update pattern as one on Claude Opus 5.6. It leaves everything already sent as it was, adds each update at the end of the conversation, and keeps that update there on later requests. Changing the system prompt, tools or an earlier message can invalidate the thinking after it and lead to a 400 error.